Each Monday, recurring work that Mei scheduled from Cowork should rebuild her shop's product catalog. This week Claude reports that the rebuild was cancelled because it asked a question about duplicate listings.

The rebuild is an MCP task, a long job that a Model Context Protocol (MCP) server runs itself, and running tasks can ask for input. Three places offer no way to answer: the **Cowork** option, Claude Code's cloud scheduled tasks, and recurring work scheduled from a chat or from Cowork.

Mei should start the MCP task again from an interactive Claude Code terminal session, where the task can open a dialog for her answer. The same remedy applies in any other session or chat where Claude reports that the question cancelled the MCP task.